**I'm new to this. My cross-organization report shows project IDs, and finance wants readable names. How do I look them up with the same parent key?**

You need different keys for that step. In the Claude Platform Usage and Cost Analytics API (reports by project are in beta, header `analytics-usage-cost-2026-08-24`), a parent organization's key reports across its child organizations and can group rows by `claude_project_id`, provided that every organization read has access to project tags. That key can't call Get Chat Project Usage or Get Project Usage, which are the requests that you would use for names.

Fetch the project names with each child organization's Analytics API key instead, then match them to the IDs in the report that you pulled with the parent key.